**Parallelization, specialization, escalation**

Parallelization, specialization, and escalation are three patterns that work well for multiagent coordination in Claude Managed Agents (beta). Parallelization fans out independent subtasks at the same time, and the agent synthesizes the results. Specialization routes work to agents with domain-focused system prompts and tools, such as a security agent or a documentation agent. Escalation consults a more capable agent, or an advisor model, on a subset of complex subtasks; advisor models aren't available on Amazon Bedrock. Coordination best suits complex tasks that span a variety of surfaces or consist of multiple well-scoped tasks with an overall goal.